# What a fold does to a multi-agent system

Anthropic's single-agent-loop-kit is a reference implementation, not maintained, for moving a router-plus-subagents system toward one agent loop that loads skills and tools on demand. Step 3 of the kit's skill, `skill/steps/03-fold.md`, handles a subagent whose verdict is `fold`. Three things happen to such a subagent: what it knows becomes a skill, the API calls it made become tools the main agent calls directly, and its route disappears. The step works through one subagent at a time.

The router changes too. On the first fold it becomes the main agent, free to answer the user and call tools itself, so its "never answer, always delegate" rules are taken out. The kit treats that removal as part of the same change and scores it in the same eval run.

The subagent's prompt is then read line by line, and each line has one of five fates. Procedure and domain knowledge, meaning how to do the job, in what order and what to watch for, move into the skill body. Hard limits such as policy checks, approval rules and "never do X unless Y" move into the tool, which enforces them. Policies, definitions and specs go to a reference file inside the skill, or to a lookup tool when the material is large or changes often. Persona, tone and greetings are deleted, because the main system prompt owns the voice. Instructions written for an older model, such as shouting, "think step by step" or reminders to use tools, are deleted as well.

Sometimes nothing remains for the skill body. In that case no skill is written. The kit notes that a thin subagent often turns into tools alone and calls this a good result.